`agent()` prompts that a Claude Code workflow script computes were changed in version 2.1.277 on Bedrock, Vertex and Foundry. They now reach the subagent framed as script-authored text, so the safety classifier does not read them as the user. The Bash sandbox instructions on those three providers changed in the same version too, moving to the first-party wording. That wording frames the sandbox as the boundary of what the task was given.